Claude in Amazon Bedrock was what ASAPP found when it searched for a more secure solution for its AI customer service. According to Anthropic's case study, using Claude this way eliminated ASAPP's need for a sensitive data redaction pipeline, the process it had used to remove sensitive information from requests to its earlier provider and put it back into responses afterward.